Tines 3B, an enterprise AI platform powered by Claude, supports linked billing, a feature that is in beta. It applies to customers whose Claude Platform organization is billed directly by Anthropic. Such a customer can link the organization in Tines 3B, and Anthropic then bills the customer for the Claude usage that takes place there.